A product manager tries the team's Zoom chat prototype on his own laptop. It works for the developers, but his browser console reports that a request was blocked, with the code `ERR_BLOCKED_BY_CLIENT`.

According to the Team Chat runbook in the partner-built Zoom plugin (anthropics/knowledge-work-plugins), this error usually means interference from an extension, an ad blocker or a privacy filter. The runbook suggests three checks:

- Re-test in Incognito.
- Temporarily disable blockers for the host.
- Validate with curl first.

He asks a developer to confirm with curl that the backend answers, then opens the prototype in an Incognito window and briefly turns off his blockers for that host. The runbook says "usually", so these checks serve to confirm the likely cause before anyone changes application code.